**Rename or delete? A `tool_addition` block in my conversation defines a custom `wait` tool and I need the real wait tool back.**

Check whether Claude ever called the custom tool. In the Claude Messages API, a `tool_addition` block that defines a custom tool named `wait` replaces the wait tool that async tools rely on.

If Claude never called the custom tool, you can remove the block. If Claude did call it, renaming is the fix: give the tool another name in every block that defines it, and rename its earlier calls in `messages` as well.

Appending another reference to `wait` won't help in the meantime. Until the custom tool is renamed or its block is removed, a later reference to `wait` doesn't bring the wait tool back.